**Visual signatures versus legally binding e-signatures**

A legally binding e-signature calls for a dedicated signing service, according to the README of Anthropic's PDF Viewer plugin in the anthropics/knowledge-work-plugins repository. What the plugin itself offers is narrower: an image of a signature or of initials placed on the PDF page, with no certification and no cryptographic signing behind it. The command that adds this visual signature image is:

```
/pdf-viewer:sign
```